**`jsonschema` validation before posting findings to a tracker**

`jsonschema` is the validator that the Claude Cookbook's vulnerability detection agent tutorial (April 22, 2026) suggested for the JSON emitted by its report step, a toolless `query()` call in the Python Claude Agent SDK. Validation comes first in a three-part handoff to an issue tracker: validate the findings, map them to SARIF or to the tracker's own ticket schema, then POST them. In production you would retry when validation fails. The schema to check against requires every field:

```python
REPORT_SCHEMA = {
    "type": "object",
    "properties": {
        "findings": {
            "type": "array",
            "items": {
                "type": "object",
                "properties": {
                    "id": {"type": ["string", "null"]},
                    "category": {"type": ["string", "null"]},
                    "severity": {"type": "string", "enum": ["critical", "high", "medium", "low"]},
                    "file": {"type": ["string", "null"]},
                    "description": {"type": ["string", "null"]},
                    "recommendation": {"type": ["string", "null"]},
                },
                "required": ["id", "category", "severity", "file", "description", "recommendation"],
            },
        }
    },
    "required": ["findings"],
}
```